The valuation tabs added in Task 3 feed six charts in Task 4 (Chart Generation) of the initiating-coverage skill in `anthropics/financial-services`. chart_28 DCF Sensitivity (DCF is discounted cash flow) is mandatory and uses the Sensitivity Analysis tab. chart_29 DCF Waterfall uses the Enterprise Value components on the DCF tab. chart_30 Trading Comps Scatter and chart_31 Peer Multiples both use the Comparable Companies tab. chart_32 Valuation Football Field, also mandatory, and chart_33 Price Target Scenarios use the Valuation Summary tab, though chart_33 can instead be calculated from scenarios.